After a new capability has been wired into an electronics store's assistant, the reviewer on the pull request asks how anyone knows that it is really hooked up. Step 5, Verify, of the `/add-commerce-flow` command in the commerce-builder Claude Code plugin (repository anthropics/commerce-agents) begins with three checks that answer him.

First, the skill index in the static prompt lists the flow, confirmed through `SkillRegistry.names` or the port's equivalent. A port is a project that carries its own versions of the reference tool contracts and handlers, whereas a Python project imports them. Second, the linter passes on the changed backend, and so does the type checker when the project has one; on a port, both also cover the registry and executor. Third, the new eval cases load in the project's harness, or at least parse as JSON.